**Q: My impression is that the tripwire tests in anthropic-sdk-python are meant to be temporary. Is that so, and should I still bother writing them?**

Your impression is correct, and you should still write them. Tripwire tests compare a hand-written list with the generated type it was derived from, and the repository's CLAUDE.md calls them a stopgap. The stated goal is for the generator, which produces most of the SDK from the OpenAPI spec, to emit anything that depends on generated output, so that a spec change updates it directly.

Each tripwire goes away once the generator produces the code it guards. Until that happens, the guide tells contributors to keep writing them.